**Ruby dev asking: a teammate reads `anthropic-workspace-id` in Python with `with_raw_response`. What's my equivalent in the Anthropic Ruby SDK?**

Middleware. Ruby is the one Anthropic SDK where you read Claude API response headers, such as `anthropic-workspace-id` and `anthropic-organization-id`, through middleware, the same mechanism that exposes the request ID on successful calls.

Every other SDK has a raw-response accessor, which lets you read the headers of a response:

- Python: `with_raw_response`
- TypeScript: `.withResponse()`
- Java: `.withRawResponse()`
- C#: `WithRawResponse`
- Go: `option.WithResponseInto()`
- PHP: `->raw`
- Rust: `.with_response()`

The names are easy to mix up across languages. TypeScript and Rust leave out the word "raw", while Python, Java, and C# include it.